Restoring web search in Claude Desktop after a firewall or secure web gateway has blocked it takes action from two parties. The network team first permits the web search traffic to the agency's Claude for Government host for the users who are affected. Each user then either restarts Claude Desktop or chooses **Connect** beside **Web Search**. A record of every failed attempt, with any block page that the network sent back, is in the user's `main.log`.